**Q: We run our services on a cluster and package them with Helm. What does the claude-automation-recommender skill say about giving Claude access to that side of things?**

Its answer is Kubernetes MCP, which it lists as best for Kubernetes cluster management. The skill ships in the claude-code-setup plugin, and its `mcp-servers.md` file catalogs MCP (Model Context Protocol) servers, which connect Claude to external tools and services. Kubernetes MCP sits in the Containers & DevOps group alongside Docker MCP. The file recommends it in three situations: when K8s manifests exist, for deploying and scaling pods; when Helm charts are in use, for package management; and for cluster debugging, where pod logs and status are the examples. Your Helm charts match the second situation.